A cloud engineer at an insurance broker reaches Claude through Amazon Bedrock from a Go service. He has two open tickets. One asks for a client that his installed library doesn't contain, and the other asks why the way beta features were requested changed after an upgrade in November 2025.

Both answers lie in the release history of the Anthropic Go SDK (anthropic-sdk-go). The missing client is AnthropicBedrockMantle, which version 1.32.0 added for Bedrock on 2026-04-07. Any earlier version lacks it, so he needs 1.32.0 or newer. Version 1.36.0 (2026-04-14) then switched the Mantle client to use an auth header.

The second ticket traces to version 1.17.0 (2025-11-05), which changed the SDK's Bedrock support to re-route beta headers through the request body. When he inspects Bedrock requests made after that upgrade, the body is where he should look for the beta values.